`mcpScheduledTaskApprovalLifetimeDays`, the Claude Desktop on 3P (third-party) key for how many days a scheduled task reuses a persistent MCP tool approval, has a second role when `mcpPersistentAlwaysAllowEnabled` is off. That other key normally removes the persistent "Always allow" options when disabled. A lifetime of 1 or more brings the persistent option back, but for scheduled tasks only.